A claude.ai chat that continues in a session in the cloud is returned by the Claude Compliance API as one chat, and Claude may give the user files from that session. For Claude Enterprise integrations looking for those files, `generated_files` isn't the only array to inspect. Get chat messages can list them on the assistant message in `files`, the same array that normally carries user uploads, so read `files` on messages of both roles.